Writers who have a question about how their publishing platform works, run into a publishing problem, or want monetization options explained can be helped by an AI agent. Anthropic's case study on Decagon, a customer support software platform that builds its agents with Claude, describes this use at one of Decagon's customers. That customer is the self-publishing platform Substack.